Web search plus the user's own input is enough to run commands such as `/call-summary`, `/forecast` and `/pipeline-review`, even with nothing else hooked up. A user who later connects a customer relationship management system (CRM), email and other tools gets more capable commands, according to the Claude marketplace listing. This design, standalone with optional connections, applies to every command in the Sales plugin for Claude.